A competitive-intelligence specialist has a list of rival drugs, some under brand names, and wants their trials included in a forecast. In Anthropic's Clinical Trial Forecast skill, such drugs go in `registry.pathway_interventions` of project.json, which Claude writes under the forecast_scope.md prompt. It lists 5-25 registry intervention names for drugs on the same target or pathway and for direct competitors. Each entry is one drug, given as an INN or sponsor code spelled as the registry lists it, and never as a brand name, class name or dose, so his brand names can't be entered as written.

The drug under test is included when it is public. Old generic drugs with huge unrelated trial footprints are left out. Trials of the listed drugs are pulled in any condition, because phase 2 to phase 3 pairs in the class are the model's anchor.